# Troubleshooting the Datadog connector in Claude Tag

Begin by confirming that the connector is live. Go to a channel where it is on, open a new thread, and ask:

```text
@Claude what can you access from this channel?
```

A live connector shows up as Datadog in Claude's list.

**Claude isn't using Datadog in a thread that was already running.** Only new threads pick up a newly added connector by themselves. In an existing thread, name the service in your request, for example by asking Claude to use Datadog to look at a monitor.

**Claude can't read metrics, monitors, or dashboards.** Check whether **Claude's application key** was filled in. The connect form accepts a blank value there, so a connector can be saved without it, but those reads require the Datadog Application key.

**The keys don't work at all.** Compare the connector entry with the site of the Datadog account. Every Datadog site has its own API host, and a key is valid only against its own site. A key from an account on US3, for instance, belongs with **Datadog (US3)** and not with the plain **Datadog** entry, which targets US1.

**Claude can't manage keys, users, integrations, or log configuration.** This is how the connector is built. Its path prefixes, which determine the API routes Claude may call, cover read and query routes only: metric, log, trace, and RUM queries, monitors, downtimes, dashboards, SLOs, notebooks, events, hosts, service definitions, and incident search. An admin who wants to allow another route can edit the credential from the connector's **Access from** table under **Organization settings > Claude Tag > Claude's connectors**.